Managing glossary terms in Qlik Cloud from Claude is handled by tools whose names state their targets. A glossary has `qlik_create_glossary`, a category has `qlik_create_glossary_category`, and a term has both `qlik_create_glossary_term` and `qlik_delete_glossary_term`. Term links are covered by `qlik_create_glossary_term_links`. All five belong to Qlik MCP, the integration presented on the Qlik listing in the Claude Marketplace.